**Account tools and ecosystem tools in Draup for Sales, compared**

The Claude marketplace listing for Draup for Sales, Draup's account intelligence plugin for B2B sellers, names two large families of tools. Tools prefixed `accounts_` are account-level, concerning one company. Tools prefixed `ecosystem_` are industry-level, concerning a vertical. The table pairs some tools from each family by the topic in their names.

| Topic | Account-level | Industry-level |
|---|---|---|
| Financials and spend | `accounts_financials_forecast_v3`, `accounts_financials_revenue_by_region_post_v3`, `accounts_financials_revenue_rnd_timelines_v3` | `ecosystem_get_vertical_it_spend` |
| Hiring and employers | `accounts_hiring_timeline_v3`, `accounts_get_skills_architecture_v3` | `ecosystem_get_vertical_organization_top_employers` |
| Workforce change | `accounts_talent_flow_workforce_trends_v3` | `ecosystem_get_organization_increasing_workforce`, `ecosystem_get_organization_decreasing_workforce` |
| Customers and outsourcing | `accounts_customers_summary_v3` | `ecosystem_get_vertical_outsourcing_customers`, `ecosystem_get_vertical_outsourcing_vendors` |

The industry family also includes `ecosystem_get_vertical_key_priorities` and `ecosystem_get_vertical_organization_top_startups`. One naming difference separates the families: the listed `accounts_` tools end in `_v3`, while the `ecosystem_` tools carry no such suffix.

Workforce data shows how the two levels differ in content. For a single account, Draup for Sales covers job postings, headcount trends and the skills that the company is hiring for. For a vertical, its industry views identify the top employers and the fast-growing or shrinking companies. The same industry views also report the vertical's top priorities, IT spend and outsourcing vendors. A question about which skills one company is recruiting belongs to the account level, whereas a question about which companies in an industry are shrinking belongs to the industry level.